A `user.message` event can carry a URL to an agent that needs it for web fetch. In Claude Managed Agents sessions with async tools (beta header `managed-agents-2026-04-01`), this matters for URLs returned by a custom tool, because a URL in such a result might not count as one that appeared in the session. The event is the second step. Before sending it, the developer must check that the URL is one they expect.